**Can I get browser-style developer tools inside Claude Desktop?**

*I think my Model Context Protocol (MCP) problem is on the client side, not in my server. Is there some way to turn on an inspector in Claude Desktop, like in Chrome?*

Claude Desktop can open Chrome's developer tools for investigating client-side errors. To enable them, create a file named `developer_settings.json` that sets `allowDevTools` to true.

On macOS:

```bash
echo '{"allowDevTools": true}' > ~/Library/Application\ Support/Claude/developer_settings.json
```

On Windows, in PowerShell:

```powershell
'{"allowDevTools": true}' | Set-Content "$env:AppData\Claude\developer_settings.json"
```

With that file in place, open DevTools with `Command-Option-I` on macOS or `Ctrl+Alt+I` on Windows.